**I assumed the Dragonboat plugin for Claude was only for product managers. Is that right?**

No, the audience is wider than that. Dragonboat's listing in the Claude marketplace names three groups: product teams, engineering teams and go-to-market teams. All of them, it says, can use the plugin to work with live data and insight. That data comes from two places, namely Dragonboat itself and the tools that have been synced into Dragonboat. So an engineering or go-to-market team is just as much an intended user as a product team, and what they work with is not limited to information entered directly in Dragonboat.